**Q: I assumed raw archiving in the Zoom Meeting SDK was part of the recording controller. Is that correct?**

No, they are separate controllers with separate getters. According to the singleton hierarchy guide in the Zoom plugin (anthropics/knowledge-work-plugins), `IMeetingRecordingController`, obtained with `GetMeetingRecordingController()`, controls local and cloud recording. Raw archiving for compliance belongs to `IMeetingRawArchivingController`, obtained with `GetMeetingRawArchivingController()`.

File transfer, by contrast, does share a controller with another feature: `IMeetingChatController`, from `GetMeetingChatController()`, handles both in-meeting chat and file transfer. All three are cross-platform controllers, meaning feature objects that you fetch from the meeting service, `IMeetingService`, rather than construct yourself.